**`client.beta.messages.create` with the advisor tool**

`client.beta.messages.create(...)` is the SDK method for requests that include the advisor tool, a beta server-side Claude API tool through which the request's model (the executor) consults a second model (the advisor). The call passes `betas=["advisor-tool-2026-03-01"]`, shown here in Python with the other arguments elided:

```python
response = client.beta.messages.create(
    betas=["advisor-tool-2026-03-01"],
    # model, messages, tools (including the advisor tool), ...
)
```

The alternative to the `betas` argument is to set the same value as an HTTP header: `anthropic-beta: advisor-tool-2026-03-01`.